For each model her city transit chatbot adopts, a developer files an Opus document in one folder and a Sonnet document in another. The habit worked for four versions. Now the bot uses Claude Opus 5.6 and Claude Sonnet 5.6, and she can find only one document to file.

One is the right number. Anthropic documents both models in the Claude Opus 5.6 and Sonnet 5.6 System Card, at https://www.anthropic.com/document/claude-opus-5-6-sonnet-5-6-system-card. A system card is Anthropic's detailed documentation of a Claude model, and some cards cover more than one model. Her two-folder habit matched versions 4.5, 4.6, 5 and 5.5, where the Opus model and the Sonnet model each have a separate card. For version 5.6 she files the same link under both Opus and Sonnet.